Sign-in rules take precedence over the shared OAuth rules of Claude Platform whenever the two differ for a sign-in request. The shared rules cover what signing in with Claude (beta) has in common with Linked billing: endpoints, client authentication, token requests, lifetimes, redirect URI rules, and definitions of terms. A developer follows those common rules as the base and switches to the sign-in-specific rule at any point where they disagree.